**Budgeting tokens for a research agent: is old reasoning free once it's cached?**

*My spreadsheet covers the system prompt, tool results and user text. I left out Claude's earlier thinking because I figured the cache absorbs it.*

Add it back in. On the Claude API, thinking blocks that are read from the prompt cache count as input tokens in usage metrics, so cost calculations and token budgets have to include them.

This is easy to overlook because thinking blocks can't be marked with `cache_control`. They still get cached as part of the request content when you pass them back with tool results. To see what a request processed, add `cache_read_input_tokens`, `cache_creation_input_tokens` and `input_tokens`. When pricing the reads, use your model's own cache read rate, since it differs by model.